A pottery studio lets members book kiln firings by chatting with Claude. The volunteer who maintains the bot pinned its Claude SDK version in spring 2026 and hasn't touched it since, reasoning that working software should be left alone.

That pin carries a specific risk for the tool runner (beta), the SDK helper that executes tools when Claude calls them. On models later than Claude 5.5, a turn whose output doesn't match its schema can end with the stop reason `schema_enforcement_failed`. SDK versions released before August 26, 2026 can execute the tool calls of such a turn, even a call that is unfinished. For the studio, that could mean a half-specified booking.

The fix is to upgrade to the latest version of the SDK. A few opt-in paths can still run a failed turn's calls afterward, such as turning on `run_tools_eagerly` in Python or `runToolsEagerly` in TypeScript.